**Q: I keep pressing `y` to confirm a delete in Claude Code's `/artifacts` and it won't take. Which key is it?**

Press 2. The `y` and `n` keys stopped answering the `/artifacts` delete confirmation in Claude Code 2.1.305 (October 20, 2026). That release gave the confirmation these keys:

- 1 or Enter keeps the artifact.
- 2 deletes it.
- Esc cancels.

Enter is the one that can surprise people who expect it to confirm: in this dialog it keeps the artifact, exactly as 1 does. Of the keys that the confirmation accepts, 2 is the only one that deletes.